# Troubleshooting: PR Steward setup is blocked by access or availability

**Applies to:** setting up PR Steward, the Claude Code feature that watches GitHub pull requests. The messages below appear on the **Claude Ship** page, https://claude.ai/admin-settings/claude-ship.

## Symptom: you can't add a repository with your GitHub account

**What you see:** a message that your GitHub account "cannot push to that repository", or one saying that adding the repository "needs write access".

**What it concerns:** the GitHub account you connected can't push to that repository.

**Fix:** connect an account that can push. If you have no such account, hand the step to an Owner or a Claude Ship admin. The role isn't sufficient alone, since the person you ask must be able to push to the repository.

## Symptom: the page says PR Steward is unavailable

**What you see:** **PR Steward isn’t available for your organization.**

**Fix:** start with the PR Steward requirements and check your organization against them. Then look at the **Runs for** setting. When its value is **Listed users only**, add a username.

## A similar message with a different fix

`PR Steward can't be enabled right now: billing setup is temporarily unavailable` also stops setup, but it has a simpler answer. Try again in a few minutes.

## Quick reference

| Wording contains | Next step |
| :- | :- |
| "cannot push to that repository" or "needs write access" | Use an account that can push, or ask an Owner or Claude Ship admin who can |
| "isn’t available for your organization" | Check the requirements, and add a username if **Runs for** is **Listed users only** |
| "billing setup is temporarily unavailable" | Retry after a few minutes |